Lawyers adopting AI should describe what they need in natural language, according to guidance that Anthropic published in December 2025. The recommendation rests on the experience of Mark Pike, the company's Associate General Counsel, who does not know how to code. Pike said that typing a normal sentence about what he wanted worked for him. The tool in his story, which at first glance had seemed like "something from the Matrix," was Claude Code.